Asked by Anthropic who uses Claude most in the deployment, the manager running it day to day named the monitoring, evaluation, and learning (MEL) team and the Community Accountability team as the heaviest users. The manager was Nayid Orozco, AI Solutions and Delivery Manager, and the organization was Prosper Global, a global humanitarian group that ran a 13-team pilot of Claude.